**I figured Claude's code execution tool was just billed through tokens. My scripts finish in seconds, so the cost is tokens only, correct?**

Only when the request also includes `web_search_20260209` or `web_fetch_20260209` (or a later version), which makes code execution free beyond token costs. Without one of those tools, the Claude API bills the code execution tool by execution time, and that time is tracked separately from token usage.

Execution time has a minimum of 5 minutes, so a script that finishes in seconds is still subject to that minimum. Time-based usage draws first on the 1,550 free hours that each organization receives per month. Usage past that allowance is charged at $0.05 USD per hour, per container.